**Q: Just give me the prompt for redlining an MSA in Claude Cowork.**

With the MSA and your contract playbook in the working folder, paste this:

```
Review this MSA clause by clause against our contract playbook. For each clause, mark it green, yellow, or red against our standard, explain why in one or two sentences, and where it's yellow or red draft the redline and the rationale for opposing counsel.
```

Every clause gets a color and a short explanation, and only the yellow and red ones get a redline plus a rationale. The prompt works whether or not you have the Commercial Legal plugin.